A couple's brokerage account has both their names on it, and their advisor needs to know in what capacity each person holds it and which system says so. The title line alone doesn't settle that.

The estate-and-tax-brief skill in Anthropic's Claude for Financial Advisors plugin sets rules for the Actual titling / beneficiary cell of its comparison table. The cell carries the value a system returned and names that system. Where the system reports owners and their roles, as a custodian does, the cell lists each owner with the role given (owner, joint tenant, trustee) beside the registration. It does not stop at the account's title line.

One more rule keeps the cell unambiguous. When one system has returned the value, the cell never also marks another system as pending, since "— pending [system]" is reserved for a cell that no system filled.